**Must I drop to the raw HTTP response to get an undocumented property?**

*The API response has a property the Python SDK doesn't document. I was about to rewrite the call with `.with_raw_response` and parse JSON by hand.*

No rewrite is needed. Responses in the Anthropic Python SDK are Pydantic models, and undocumented properties are available on them as extra fields. Read a single one as an attribute, or fetch the whole set as a dict from `model_extra`:

```python
from anthropic import Anthropic

client = Anthropic()
response = client.messages.create(
    model="claude-opus-5-6",
    max_tokens=1024,
    messages=[{"role": "user", "content": "Hello"}],
)

print(response.unknown_prop)  # one extra field
print(response.model_extra)   # dict of all extra fields
```

`unknown_prop` is a placeholder, so replace it with the property's real name.